**New Claude Tag Bundle: does it come with any access by default? Is there a cap on how many we can have?**

It comes with none. In Anthropic's beta organization API, you create a Bundle with the Create Bundle endpoint:

```
POST /v1/organizations/claude_tag/bundles
```

The resulting Bundle grants nothing and is not attached to anything. Its Plugins, GitHub repositories, credentials and domains are handled afterward through their own endpoints.

There is a cap. If the organization already has 400 or more Bundles, Create Bundle returns a 400 error. The two numbers happen to match: the threshold is 400 Bundles, and the HTTP status code is also 400.